A mapping developer shrinks every image to "about 2000 pixels wide" before sending it to claude-fable-5, hoping this matches what the model sees. He doesn't have to guess.

Anthropic's vision coordinates guide, under "Resize your image before uploading", provides a reference implementation, `resized_size(width, height, max_edge, max_tokens)`. It computes the exact size Claude resizes an image to before padding. Images that already fit within the limits are returned unchanged. The defaults below suit high-resolution-tier models such as claude-fable-5; standard-tier models use 1568 for both. A visual token is one 28×28-pixel patch.

```python
import math

def count_image_tokens(width, height):
    return math.ceil(width / 28) * math.ceil(height / 28)

def resized_size(width, height, max_edge=2576, max_tokens=4784):
    def fits(w, h):
        return (
            math.ceil(w / 28) * 28 <= max_edge
            and math.ceil(h / 28) * 28 <= max_edge
            and count_image_tokens(w, h) <= max_tokens
        )

    if fits(width, height):
        return (width, height)
    if height > width:
        resized_h, resized_w = resized_size(height, width, max_edge, max_tokens)
        return (resized_w, resized_h)
    aspect_ratio = width / height
    lo, hi = 1, width
    while lo + 1 < hi:
        mid = (lo + hi) // 2
        if fits(mid, max(round(mid / aspect_ratio), 1)):
            lo = mid
        else:
            hi = mid
    return (lo, max(round(lo / aspect_ratio), 1))
```

He resizes to the size this Python function returns, then uploads.